# How Claude for Manufacturing Remembers a Plant

Claude for Manufacturing is a plugin in the `anthropics/claude-plugins-official` repository, published as a reference implementation that is not actively maintained. Its skills share a rules file, `shared/replies.md`, which sets out where a plant's information is kept. The plant profile and the plant's rates are written once, by the `onboarding` skill. Every later run finds them without a folder, a project or an upload.

The memory consists of three private artifact pages, each named for the company.

**`Plant setup: <company>`** holds the file `setup/plant-context.txt`, which contains the `## Plant context` block. No rate values appear in it, and for that reason it can be shared with teammates. The `render` command of the plugin's `plant_setup.py` script refuses a rate value in the setup file.

**`Plant rates: <company>`** holds `setup/plant-rates.txt` and the `## Plant rates` block: each rate's value, its state, who gave it and when. The readable view shows states only, and the page stays private.

**`Open work: <company>`** holds `setup/open-work.txt` plus the `inquiries/` and `sourcing/` folders. Three blocks persist there between conversations: `## Dashboards` for dashboard URLs, `## Open inquiries` with one line per paused RFQ, and `## Sourcing events`, the supplier tracker. The paused intake forms, bid records and selection records that those blocks point to are stored with them. Its readable view shows references and states, never a price.

Skills read and publish the pages with the artifact tools, which are `Artifact` in Claude Code and `mcp__claude-artifacts__*` in Cowork; either counts. An older page may carry the setup or rates file as `.md` (`setup/plant-context.md`, `setup/plant-rates.md`), which is read when the `.txt` file is not there. Whenever the artifact tools exist, in either product, a new chat with nothing attached picks up the open work where the last one stopped.